**Get Session on Claude Platform on AWS**

On Claude Platform on AWS, the beta Get Session endpoint is called at `aws-external-anthropic.$AWS_REGION.api.aws` with a SigV4-signed request. curl signs it through `--aws-sigv4`, using the AWS access key pair passed in `--user`. The AWS session token travels in `x-amz-security-token`, and the workspace in `anthropic-workspace-id`. The call returns the Managed Agents session named by `$SESSION_ID`.

```bash
curl https://aws-external-anthropic.$AWS_REGION.api.aws/v1/sessions/$SESSION_ID \
    -H 'anthropic-version: 2026-10-21' \
    -H 'anthropic-beta: managed-agents-2026-04-01' \
    --aws-sigv4 "aws:amz:$AWS_REGION:aws-external-anthropic" \
    --user "$AWS_ACCESS_KEY_ID:$AWS_SECRET_ACCESS_KEY" \
    -H "x-amz-security-token: $AWS_SESSION_TOKEN" \
    -H "anthropic-workspace-id: $ANTHROPIC_AWS_WORKSPACE_ID"
```